Testing the backend directly should come before debugging a Zoom Team Chat integration in the browser. With a base URL variable pointing at the server, three requests cover the configuration, the bot token and the channel list:

```bash
TEAM_CHAT_BASE_URL="http://YOUR_HOST:YOUR_PORT"

curl -sS "$TEAM_CHAT_BASE_URL/team-chat/api/config"
curl -sS -i "$TEAM_CHAT_BASE_URL/team-chat/api/bot/token"
curl -sS -i "$TEAM_CHAT_BASE_URL/team-chat/api/channel/list"
```

These commands make up the "Run Curl Probes" step of the Team Chat 5-Minute Preflight Runbook in the partner-built Zoom plugin for Claude.